**Q: Which other illnesses and medications keep someone out of a trial drafted with the clinical-trial-protocol skill?**

Two exclusion categories in Anthropic's clinical-trial-protocol skill, from the anthropics/healthcare GitHub repository, address this.

Other comorbidities, with 3-5 criteria, cover severe pulmonary disease (which the protocol must specify), active neurological disease such as seizures or recent stroke, psychiatric conditions that impair compliance or consent, active autoimmune disease requiring treatment, and bleeding disorders or coagulopathy.

Concurrent medications, with 2-3 criteria, cover prohibited medications, which the protocol lists; chronic immunosuppressants, with exceptions stated; and concurrent trial enrollment. Taking part in another trial therefore sits under the medications heading rather than the logistical one. These are draft criteria for a preliminary protocol, which the skill's README says is not medical, legal or regulatory advice.